**The `enterprise_` pairing code for Claude Tag**

The pairing code starting with `enterprise_` pairs an entire Slack Enterprise Grid with a Claude organization, which fixes Claude Tag direct messages that never respond for users homed in unpaired workspaces. When a Grid Org Owner or Org Admin sends `@Claude connect`, the reply includes two codes. Redeem the `enterprise_` code in the pairing step, not the one starting with `workspace_`. Pairing codes are single-use and expire 15 minutes after Claude posts them.